Looking at the history of a currency together with policy, curves, positioning and commodity context is a research task that the FXMacroData plugin supports with its own slash command. A user who has added FXMacroData from the Claude marketplace and wants currency history researched against those four kinds of background can run `/currency-context`.